To give one user of the Claude for Office add-in a model picker of their own, the organization's bootstrap endpoint, which the add-in calls at startup for per-user JSON, returns a full list of that user's models. The list overrides the manifest's, so each model the user should keep needs an entry. An entry is either an id string such as `"claude-sonnet-5"` or an object that pairs an id with a label. The key is `available_models`, and it behaves like its manifest counterpart:

```json
"available_models": [{ "id": "claude-opus-4-8", "label": "Opus 4.8" }, "claude-sonnet-5"]
```